Relief sets in at a trade-show organizer when the setup step that broke on Tuesday succeeds behind the newly configured corporate proxy. The developer, who had been following a repair for the exhibitor assistant's MCP tunnel in Claude Enterprise, is about to close the ticket.

The passing rerun doesn't complete the interrupted work. As soon as setup passes, have an Owner revoke any setup token under **Setup tokens** on the tunnel's page, and check the tunnel's certificate authorities (CAs). Two jobs then remain from the failure, in this order:

1. Finish the install or procedure that failed.
2. Finish the rest of the repair that was being followed.

After that, run the tunnel client's `doctor` command to confirm that the client reaches Anthropic through the HTTP forward proxy. A client without the proxy's address connects directly and still passes the Verify connection checks.